**Q: How can I group gateway logs by Claude Code session? I'd rather not crack open every JSON payload.**

Read the `x-claude-code-session-id` request header. Claude Code includes it on its API requests, and the value is a unique identifier for the current Claude Code session. Your LLM gateway can aggregate all requests from one session by that value, with no need to parse request bodies. To total a session's traffic, for example, key your log records on this header. Like the other `x-claude-code-*` headers, it can be used at the gateway for routing, attribution, and tracing without being forwarded to the upstream provider.